A patent attorney marked a freedom-to-operate matter as clean-team during intake, and a colleague joining later asks why and who else is allowed in. The ip-legal plugin in Anthropic's claude-for-legal repository has a place for that answer. Its matter-workspace skill gives every matter a confidentiality level of standard, heightened or clean-team, and the `matter.md` template ends with a section titled "Notes on confidentiality".

When the level is heightened or clean-team, the section records three things: the reason for that level, who may see the matter files, and whether cross-matter context is permissible for this matter even if it is globally on. Cross-matter context is the practice-wide flag that can let skills read across matter folders. The attorney writes all three into the note, and the colleague can read the restrictions straight from the file.